**Q: Which standard do I follow for validating inbound tokens on an MCP server?**

Use OAuth 2.1, Section 5.2. Version 2026-07-28 of the Model Context Protocol (MCP) authorization specification says that an MCP server MUST follow the guidelines in that section when it validates the tokens arriving with requests, and it references the draft `draft-ietf-oauth-v2-1-13`. MCP states some related obligations alongside it. The server MUST do the validation before it processes the request, MUST ensure the access token was issued specifically for that MCP server, and MUST accept only tokens that are intended for itself. Following those OAuth 2.1 guidelines is mandatory for MCP servers, with no option to skip them.